**Scope of Anthropic's commercial server location statements**

Anthropic's statements on server location and traffic routing for commercial products cover offerings such as Claude Enterprise and the Anthropic API. They say that traffic may by default be routed to select countries in the US, Europe, Asia and Australia, and that data is stored in the US. Consumer products fall outside that scope: Claude Free, Pro and Max, including when accounts on those plans use Claude Code, have a separate Anthropic Privacy Center article.